Rolling a Claude Enterprise plugin back or promoting a version changes what members are served, and the Compliance API Activity Feed logs it as `claude_plugin_served_version_updated`. Uploading another version to a plugin that already exists is logged as `claude_plugin_updated`. Removing one plugin individually, whether in claude.ai or with the Plugins API's `DELETE /v1/organizations/plugins/{plugin_id}`, is logged as `claude_plugin_deleted`.